**Do I have to run tool calls myself in a Claude Managed Agents webhook handler?**

*I assumed that going webhook-triggered for self-hosted sandboxes means writing my own skill downloads and tool loop. Is that right?*

No, the SDK covers that part. Your handler drains the work queue after the `session.status_run_started` webhook fires and passes each work item it claims to one SDK method. The name depends on the language:

| SDK | Method |
| --- | --- |
| Python | `handle_item()` |
| TypeScript | `handleItem()` |
| Go | `HandleItem()` |

The method downloads skills, executes the tool calls, posts the results back, and then returns. Implementing those steps yourself is a separate option, where you call the Environments Work endpoints directly for more control. Prebuilt self-hosted workers for Managed Agents are in beta.